A developer who can accept slightly more latency in a Claude Platform agent can get back a large share of baseline context, the space taken before any work begins. The delay comes from a lookup, in which Claude spends a single extra turn finding a tool whose definition wasn't loaded upfront. That exchange of one lookup turn for a much smaller baseline is the tradeoff made by tool search.